**In Java, do I have to hardcode the Bedrock token in the client, or can it come from the environment?**

Either works in Anthropic's Java SDK on Amazon Bedrock's `bedrock-runtime` endpoint, where a bearer token replaces AWS credentials. For the environment route, set `AWS_BEARER_TOKEN_BEDROCK` and use `BedrockBackend.fromEnv()`. To supply the token in code, build the backend with `apiKey` and `region`:

```java
// Option 1: token in AWS_BEARER_TOKEN_BEDROCK
AnthropicClient client = AnthropicOkHttpClient.builder()
    .backend(BedrockBackend.fromEnv())
    .build();

// Option 2: token passed programmatically
client = AnthropicOkHttpClient.builder()
    .backend(BedrockBackend.builder()
        .apiKey("your-bearer-token")
        .region(Region.US_WEST_2)
        .build())
    .build();
```

`BedrockBackend` comes from `com.anthropic.bedrock.backends`, and `Region` comes from `software.amazon.awssdk.regions`. For models numbered 4.6 or lower, pin the SDK to a version from before API version `2026-10-21`. Those models don't support that API version on Bedrock, and requests that send it can return a 400 error.